`tool_use` and `tool_result` are the two blocks of one round trip in programmatic tool calling, the Claude API feature where code in a code execution container calls your tools. The response carries the first, with a `caller` whose `type` is the code execution version:

```json
{
  "type": "tool_use",
  "id": "toolu_abc123",
  "name": "query_database",
  "input": { "sql": "<sql>" },
  "caller": { "type": "code_execution_20260120", "tool_id": "srvtoolu_xyz789" }
}
```

You send the second in a `user` message. Its `tool_use_id` repeats `toolu_abc123`, and its `content` is passed back to the running code. Version `code_execution_20260120` or later is required.